**Incident review: the SQL rule that emptied our prompt cache (Claude Messages API, Python SDK, `claude-opus-5-6`)**

*What happened.* Dozens of cached turns into a database-refactoring session, our team lead decided that the agent must write only parameterized SQL. The harness added that one sentence to the end of the top-level `system` field. The next request read nothing from cache for the system prompt or for any earlier message, and the whole history was processed again.

*Why.* Prompt caching computes its hash over `tools` first, `system` second and `messages` last. A request hits the cache only when its prefix, up to the cache breakpoint, equals a recent request's prefix byte for byte. Because `system` comes so early, one extra sentence there alters the hash for everything behind it.

*Fix.* The rule now travels as a mid-conversation system message, meaning an entry with `"role": "system"` appended to `messages`. Earlier bytes stay as they were, the cache entry still matches, and the rule is the only fresh input.

```python
response = client.messages.create(
    model="claude-opus-5-6",
    max_tokens=1024,
    cache_control={"type": "ephemeral"},
    system="You are a database refactoring assistant.",  # never edited
    messages=history + [
        {"role": "user", "content": "Rewrite the orders report next."},
        {"role": "system", "content": "From now on, write all SQL as parameterized queries."},
    ],
)
```

Here `history` holds the earlier turns exactly as previously sent.

*Alternative rejected.* Sending the rule as user text would also have spared the cache, but the rule is an operator constraint that has to survive a user asking for inline string queries. The `system` role keeps operator priority, and appending it avoids the cache miss that editing the top-level field causes.